To cut down on slowdowns during a big spreadsheet job, reduce both the scope and the size of each request. Scope shrinks when you state which sheet and range matter, or when you move only the required sheets into a fresh workbook by copying them. Size shrinks when a large change is broken into smaller requests made in turn. Both habits help Claude for M365, which does its work inside the Office app.